`getCallHistory(accessToken, from, to)` is a JavaScript function in the Phone API Service Pattern example of the Zoom plugin, which lives in Anthropic's knowledge-work-plugins repository. It turns its `from` and `to` arguments into a query string with `URLSearchParams`, then requests the Zoom Phone call history endpoint with that string appended to the URL.

```javascript
export async function getCallHistory(accessToken, from, to) {
  const qs = new URLSearchParams({ from, to }).toString();
  const res = await fetch(`https://api.zoom.us/v2/phone/call_history?${qs}`, {
    headers: { Authorization: `Bearer ${accessToken}` },
  });
```